**Troubleshooting: Claude still shows a usage limit warning although usage credits are on**

*Applies to:* paid Claude plans (Pro, Max, Ultra) with usage credits, the pay-as-you-go balance used after included limits run out.

*Symptom:* A notification says you are approaching your session limit or a weekly limit, and it appears that access has ended.

*Likely cause:* The warning can linger while usage moves over to credits. Send your next request. With credits enabled and funds available, it goes through and the notification becomes "Now using credits."

*If the request does not go through,* check three conditions:

- **Usage credits are enabled.** The move to pay-as-you-go pricing after a five-hour session limit or a weekly limit is fully used depends on this setting.
- **The monthly spend limit has room left.** Usage on credits continues only until that cap is reached.
- **The balance is not empty.** With auto-reload off, usage stops when the balance runs out. Auto-reload makes a purchase automatically when the balance falls below a threshold you set.

*Where to look:* Settings > Usage displays real-time consumption, month-to-date credit spending, and usage history, with included plan usage shown apart from credit consumption.

*If you subscribed through the App Store or Play Store:* You can buy credits and set a spend limit inside the Claude mobile app wherever in-app purchases are available. Auto-reload is offered only on the web, so it cannot be turned on from the app.